A developer building an order desk for a furniture shop wants different behavior on different screens: a free chat, a button that must run some action, a button that must send an email, and a help page where nothing should run. One request parameter in the Claude Messages API covers all four cases. It is `tool_choice`, spelled `toolChoice` in the Java and PHP SDKs and `ToolChoice` in the C# and Go SDKs.

- `auto` leaves it to Claude whether a tool gets called.
- `any` requires a call, and Claude selects the tool.
- `tool` requires a call to the tool the developer names.
- `none` stops Claude from calling tools.

The `any` and `tool` types are known as forced tool use. Claude Fable 5.2 and 5.1, Mythos 5.2 and 5.1, Opus 5.6 and 5.5, and Sonnet 5.6 and 5.5 answer both with a 400 error. Other models accept them, except with manual extended thinking.